Which parts of a Claude request end up cached when one block carries `cache_control`? The answer is that block plus all the content ahead of it, reading the request as `tools`, then `system`, then `messages`. For a marker on a block in `messages`, the tool definitions, the system prompt and the earlier messages are covered too. This span is the full prefix that prompt caching in the Messages API operates on.